**One header script for many MCP servers in Claude Code**

*I have five internal MCP servers and don't want five nearly identical auth scripts. Can a script tell which server it's being run for?*

It can, through environment variables that Claude Code sets whenever it executes a `headersHelper`, the command that generates headers at connection time:

| Variable | Contents |
| :- | :- |
| `CLAUDE_CODE_MCP_SERVER_NAME` | the MCP server's name |
| `CLAUDE_CODE_MCP_SERVER_URL` | the MCP server's URL |
| `CLAUDE_PLUGIN_ROOT` | the plugin's root directory |

Point every server's `headersHelper` at the same script and branch on the name or URL. Be careful with `CLAUDE_PLUGIN_ROOT`: it's set only when a plugin provides the server.